Status `401` from the Admin API `desktop_config` endpoint concerns the key in the `x-api-key` request header. The endpoint, which serves the Claude Desktop Enterprise Admin Console configuration as JSON, returns it in four situations: the key is unknown, it was deleted, it is disabled, or it has expired. A new Admin API key is created by the Primary Owner at claude.ai, in the Claude Desktop deployment's organization, under **Organization settings > API** with **Create key**.